Connecting a camera or a live stream over RTSP, RTMP or HLS, watching it for events and sending webhook alerts is a job that the VideoDB plugin in the Claude marketplace assigns to its `screen-recorder` skill. Screen recording belongs to the same skill. The listing attaches a condition to this recording and live video work: the people affected get prior notice and give their consent.